A solutions architect is scoping a project that pulls live audio and transcripts out of Zoom meetings. Her question is how much of the connection work her team must write themselves.

The Zoom plugin's RTMS lifecycle document, in the anthropics/knowledge-work-plugins repository, points to two routes for RTMS, Zoom's media streaming flow. Of the SDK route, it says the "SDK handles all this automatically", and it links to an SDK Quickstart. The manual WebSocket route requires implementing the flow in full, and the document links to a Manual WebSocket page with the full implementation code.

Going manual means writing the steps the document lays out: the signaling handshake (`msg_type` 1 and 2), the media handshake (3 and 4), the client-ready message (7), receiving media such as audio (14) and transcript (17), and answering heartbeats (12 with 13). For connection problems, it links to a Common Issues page.